**Troubleshooting: Claude Desktop doesn't update on a device that uses a bootstrap server**

A bootstrap server is the HTTPS endpoint, named by `bootstrapUrl`, that returns each user's Claude Desktop configuration. Two separate mechanisms can hold back app updates on such a device.

*Symptom: **Check for Updates…** shows a message that begins "Your organization’s settings haven’t loaded yet".*

This occurs on macOS and Windows when machine-wide device management sets `bootstrapUrl` to the organization's own server. There, the app checks for updates only after it has applied a response from that server in the current OS user account. The wait affects the first launch in each OS user account, and it returns after `bootstrapUrl` is pointed at another host.

Fix: have the user get a response applied, which takes a sign-in where the server asks for one. Once checks have begun, signing out doesn't stop them. If the installed version can't sign in, distribute a newer version through MDM.

*Symptom: updates remain blocked after the server stopped sending `disableAutoUpdates`.*

On Claude Desktop 7.37095.0 or later, the device remembers `disableAutoUpdates` set to `true` between launches, and the block has no time limit. It lifts only when the app gets a usable response at a launch and that response either leaves out the key or sets it to `false`. The block then ends at that launch or at the one after it.

Fix: confirm that the device receives a usable response when it launches. A `401`, a `5xx`, or a response to a request with nobody signed in leaves the block in place. Signing out of Claude Desktop does end it.